"We run Claude on AWS" doesn't yet tell a C# developer which NuGet package to reference. If the offering is Amazon Bedrock, the Anthropic C# SDK package is `Anthropic.Bedrock`. If it is Claude Platform on AWS, support is in beta, and the workspace is given either through the `ANTHROPIC_AWS_WORKSPACE_ID` environment variable or by setting `WorkspaceId` on the client. That client is `AnthropicAwsClient`, and its package is `Anthropic.Aws`.